**I thought Claude models that require data retention could never run under zero data retention. Is there really an exception?**

There is one for companies that Anthropic approves through a software vendor's link. The models you mean are called Covered Models, and the data retention exemption lets your internal-use requests to them run under that vendor's Legacy zero data retention (Legacy ZDR). Two conditions sit with the vendor: it must have Legacy ZDR, and it must have completed its own steps with Anthropic. The exemption also has a gap, because it doesn't cover Cyber Verification Program requests. Don't confuse that with compatibility: the Cyber Verification Program can be combined with Enterprise Frontier Safeguards (EFS, in beta), yet its requests still fall outside the exemption.